Months ago, a network engineer adjusted his company's LLM gateway to accept `per-turn-control-2026-07-01` so that Claude Sonnet 5.5 would work in Claude Desktop on 3P (third-party deployments). Now he is preparing an app upgrade and wants to know whether the header rules need another change.

They may. In Claude Desktop 20.24353.0 or later, sessions on newer models such as Claude Sonnet 5.5 that send the per-turn control value can also send two thinking values in the `anthropic-beta` header:

- `thinking-token-count-2026-05-13`
- `thinking-display-updates-2026-08-18`

He should have the gateway accept both before upgrading. If the gateway or provider refuses one with HTTP 400 or 422, or with an HTTP 403 whose error message names the value, the session resends without it. After any other refusal, each message on those models fails until `toolSearchEnabled` is `false` and users quit and reopen Claude Desktop.